Builders who want to see how a company put a planning stage in front of its coding agents can watch David Loker explain CodeRabbit's approach. Loker, who is CodeRabbit's VP of AI, walks through how the company's orchestration system on Claude operates and which lessons its architecture holds for other builders. The session is hosted on claude.com as an on-demand webinar under the title "Plan First, Ship Faster: How CodeRabbit Built Agent Orchestration on Claude."